**I thought an on-call prefix only applied to new channels. Will Claude pick up the incident channels we already have?**

It will pick up some of them, under one condition. When an Owner adds the channel-name prefix at `claude.ai/oncall`, Claude also joins up to 20 matching public Slack channels that already exist. That's in addition to the normal behavior of a Claude Tag on-call prefix like `incident-`, which has Claude join public channels created with or renamed to a matching name.

If you have more than 20 existing matches, type `/invite @Claude` in any matching channel Claude didn't join. A prefix never adds Claude to private channels or to channels shared with another organization. On-call is available on the Team and Enterprise plans.